A string parameter called `location` leaves its expected format unstated. Adding the text "City and state, e.g., San Francisco, CA" settles it. For tools defined in the Claude API, such text goes in a `description` attached to the property within `input_schema`, and each property should have one.

```json
"properties": {
  "location": {"type": "string", "description": "City and state, e.g., San Francisco, CA"}
}
```

Clarity is also the goal for the tool's `name`, where `get_weather`, `send_email` and `search_database` are examples of descriptive choices.